# The tool-use loop in a Rust MCP client

A Model Context Protocol (MCP) client stands between a server that offers tools and a model that requests them. The Rust client in the MCP "Build an MCP client" tutorial handles one query as a loop.

Before anything is sent, the tools need translating. MCP and the Anthropic Messages API carry the same information about a tool in different Rust types, so the client's `convert_tools` function copies the name, description and input schema of each MCP tool into a `ToolDefinition`. That type serializes to the shape that the `tools` parameter expects, and a tool with no description is sent without one.

The query and these definitions go to Claude, which may request tools. Every requested tool is executed through the MCP session, and structured results are validated against their output schemas. The results then return to Claude, failures included and marked with `is_error`, alongside Claude's own blocks in unchanged form. The cycle continues until a reply contains no tool call or the constant `MAX_TOOL_TURNS` is reached, at which point the collected text appears in the terminal.

Three habits keep the conversation history sound across these rounds. Assistant blocks are fed back exactly as they arrived, and that covers thinking blocks and their signatures. The tool list travels with every request rather than only the first, which lets Claude keep calling tools from turn to turn. Finally, each query has a cap on its tool turns.

When a query uses up that cap, the terminal shows `[Stopped after 10 tool-use turns]`. A workflow that needs more rounds calls for a higher value of `MAX_TOOL_TURNS`.